**I'm brand new to Claude Platform on AWS. What does the whole setup look like before I start clicking?**

Expect four phases. Claude Platform on AWS is the Anthropic-operated Claude API platform that you access and pay for through your AWS account, so setup touches both companies:

1. Sign up on the Claude Platform on AWS service page in the AWS Console.
2. Finish setting up your Anthropic organization.
3. Create a workspace and write down its ID.
4. Sign in to the Claude Console.

The first two phases lead into the next. Sign-up redirects you to the organization setup, and once that is complete, the AWS Console prompts you to create the workspace.